Helen manages paid media for a furniture retailer. She has read a preview of an ad set edit that was drafted through Toffu, the Claude plugin that connects to her ad accounts, and she asks what actually makes it go live and where her approval comes in.

In Toffu, a drafted edit is a stored proposal, created by a propose_* tool such as propose_update_ad_set. Two tools carry proposals out: apply_change and apply_write. Each call runs one stored proposal. Toffu's listing explains that the apply call is itself the confirmation, because the client makes it after showing the user the preview. The listing also states that the server runs nothing it was not asked to apply, so any other proposals Helen has stored stay unexecuted. Applying also requires that a workspace owner or admin has turned on MCP write access in Toffu.